**I call `claude -p` from scripts, so launch time matters to me. Did Claude Code 2.1.283 really do anything for startup speed?**

It did. In Claude Code 2.1.283, `claude -p` and Claude Code Remote stopped loading the interactive UI. Two other pieces were moved out of launch: the rules for the auto-mode classifier and the Artifact tool are now loaded the first time they are used. The release also improved the latency of the first request, which now reuses the API connection that was preconnected. For a scripted `claude -p` call, skipping the interactive UI is the change aimed directly at your case.